**Worked example: three shopping subagents on sessionless MCP**

An orchestrator agent spawns three subagents to research products for a single order over the Model Context Protocol (MCP). The cart must be shared, and each browser must be isolated. With sessions, the orchestrator had two options and both failed. Sharing the parent's session shared the cart but let the subagents clobber one another's browser state. Separate sessions isolated the browsers but split the cart as well.

SEP-2567 (Final, created 2026-03-11) solves this with explicit state handles, which are IDs returned by creation tools.

**Step 1.** The orchestrator creates the cart once.

```jsonc
// → tools/call
{ "name": "create_basket", "arguments": {} }

// ← result
{ "content": [{ "type": "text", "text": "Created basket bsk_a1b2c3" }],
  "structuredContent": { "basket_id": "bsk_a1b2c3" } }
```

**Step 2.** It passes `bsk_a1b2c3` to all three subagents.

**Step 3.** Each subagent calls `create_browser()` separately and receives its own `browser_id`.

**Step 4.** A subagent that finds a product adds it to the shared cart, and the order is later checked out with the same ID.

```jsonc
// → tools/call
{ "name": "add_item",
  "arguments": { "basket_id": "bsk_a1b2c3", "sku": "shoes" } }

// → tools/call
{ "name": "checkout",
  "arguments": { "basket_id": "bsk_a1b2c3" } }
```

The result is one cart and three browsers, with the scope chosen by the model per piece of state.

The subagents also face no per-session or per-connection variation in `tools/list`, `resources/list` or `prompts/list`, so they can reuse the lists that the orchestrator fetched. A server deployment or an auth change can still alter those lists, and SEP-2549 specifies caching and invalidation for such cases.